**Q: I'd like the code Claude writes in its sandbox to call my own tools. Which code execution version should I pick?**

Choose `code_execution_20260120` or later. What you want is programmatic tool calling, where code running in the Claude API's code execution tool calls the request's other tools from within the sandbox. `code_execution_20260120` adds that capability along with REPL state persistence. In the Python SDK, the tool entry is:

```python
tools=[{"type": "code_execution_20260120", "name": "code_execution"}]
```

The earlier `code_execution_20250825` supports Bash commands and file operations, and it behaves the same way on every supported model, which makes it suitable when that is all you need. Claude Haiku 4.5 is an exception for the newer versions: neither added feature is available on it.